# Worked example: matching environment variables to Claude Code versions

A developer in October 2025 had five wishes for a Claude Code setup and wanted to know which release satisfied all of them.

1. **Skip the login shell for the BashTool**, the tool that runs shell commands. `CLAUDE_BASH_NO_LOGIN` did this from 1.0.124 (September 25, 2025), and it accepted 1 or true:

   ```bash
   export CLAUDE_BASH_NO_LOGIN=1
   ```

2. **Have one permission rule cover a Python script whose output goes to a file.** Since 1.0.123 (September 23, 2025), Bash permission rules supported output redirections when matching, so `Bash(python:*)` matched `python script.py > output.txt`.

3. **Keep slow commands alive.** Version 2.0.19 (October 15, 2025) auto-backgrounded long-running bash commands instead of killing them. The variable for customizing this was `BASH_DEFAULT_TIMEOUT_MS`.

4. **Send OpenTelemetry data through a proxy.** Support for `HTTP_PROXY` and `HTTPS_PROXY` in OpenTelemetry came with 2.0.17 (October 15, 2025). Had the exporter also needed mTLS (mutual TLS), 1.0.126 (September 26, 2025) had already added it for HTTP-based OpenTelemetry exporters, in the release that enabled `/context` for Bedrock and Vertex.

5. **Stop fetching release notes.** In 2.0.17, `CLAUDE_CODE_DISABLE_NONESSENTIAL_TRAFFIC` was extended to disable that fetching.

The required versions were 1.0.124, 1.0.123, 2.0.19, 2.0.17 and 2.0.17. The highest was 2.0.19, so that was the first release to include all five changes. The developer confirmed the installed version with:

```bash
claude --version
```